Availability of Enterprise Frontier Safeguards (EFS) for customer traffic is limited: it is a beta feature and covers select models only. EFS lets a company serving Claude keep eligible customers' safety data in a bucket that it or the customer holds. Claude Platform, Amazon Bedrock, Claude Platform on AWS and Claude Models on Google Cloud (Anthropic managed or Google managed) have setup steps to follow. For any other platform where EFS can be offered, the company contacts its cloud provider's account team.